**The encryption key check in a catch-up**

The encryption key check covers `external_key.failed` and `external_key.recovered` events that your organization webhook endpoint (Claude API, beta) may have missed. It has two steps: list the organization's customer-managed encryption keys, then validate each key in the list. A result of `success` closes the matter for a key that you received no event about. The exception is when Messages API requests fail, in which case that result doesn't end the checking.